A developer hunting for the switch that lets Claude read a PDF will not find one, because none is needed. Any Claude model accepts PDF documents, and the capability is already active whether the application uses the Messages API or Managed Agents. Claude Platform describes this state of PDF support as "always on" for both APIs. What varies is the hosting platform, where Managed Agents may not be listed or the source type may be restricted.